**Claude sits in our Slack, but it has none of our team's tools. How do we let it work with our repo and connectors there?**

Claude Tag Bundles exist for that. A Bundle collects access under one name: connectors, repositories, plugins, credentials, and domains are all examples of what it can hold. Instructions for Claude can go in too, though they are optional.

You then attach the Bundle to a Slack channel or workspace, and Claude can use that access there. A Bundle called Support tools might cover the issue tracker and the support runbooks repository. Anyone in a channel can use its Bundles through Claude, so sensitive ones belong only on private channels. Attaching through code uses the Claude Tag API, a beta for Claude Enterprise organizations only.